An HR systems lead is asked which parts of the company's people platform an AI assistant could reach, and on what terms. The company uses Darwinbox. According to its listing in the Claude marketplace, Darwinbox's MCP server gives Claude secure, permission-aware access to the Darwinbox HR platform. The listing names nine areas: Leave, Attendance, Recruitment, Onboarding, Expenses, Helpdesk, Performance, Talent and Payroll self-service. The lead can report that the coverage runs from hiring through expenses to self-service payroll. "Permission-aware" means that each action runs as the signed-in user under that person's existing Darwinbox role. The tools any one person gets still depend on the modules and tool visibility configuration the organization has enabled.